A passing bucket test is your cue to involve the Anthropic account team when the Claude Console won't let you pick the card for Enterprise Frontier Safeguards (beta). That holds on the Data retention page, and also during workspace creation for organizations with Legacy Zero Data Retention, which should leave the workspace uncreated in that situation. On Claude Models on Google Cloud (Anthropic managed), the check whose result you look up is called **Test setup**.